**A moved skill is inactive or one of its steps fails**

When a step in a custom skill or Specialist won't run after migrating from the Claude Science app, it may rely on an app-only tool like the environment manager. The instructions were preserved, so ask Claude to find a different way to do that step. When the whole skill or Specialist is inactive, it was either disabled in the standalone app or carried restrictions that don't transfer to Claude. Enable it under Plugins or Customize, depending on which one appears in the sidebar.